Session budgets and `max_tokens` handle two different jobs on the Claude Platform. A session budget limits how much one whole Claude Managed Agents session can spend, while `max_tokens` limits how long one response can be. Each should be set where it applies. Behind both of them stands the workspace spend limit, which serves as the final backstop on spending.